**Q: I keep seeing "SUSAR" in a draft from the clinical-trial-protocol skill. What is it, and what makes an event "unexpected"?**

SUSAR stands for Suspected Unexpected Serious Adverse Reaction. In the skill from Anthropic's healthcare plugin (anthropics/healthcare), it is an event that is unexpected, related to the intervention and serious all at once, and it requires expedited FDA/IRB reporting.

An adverse event is expected if it is listed in the Investigator's Brochure, the device labeling or IFU (instructions for use), Protocol Section 3.3, or FDA-approved labeling. It is unexpected if it is not listed, or if it shows greater severity, greater frequency or a different body system than listed. A listed event can thus still be unexpected.